A dated model ID such as `claude-sonnet-4-5-20250929` is never to be used in the anthropics/claude-cookbooks repository; the non-dated alias is always the one to write. For Sonnet that alias is `claude-sonnet-5-5`, for Opus `claude-opus-5-5`, for Haiku `claude-haiku-5-5` and for Fable `claude-fable-5-1`. The place to check for the latest versions is platform.claude.com/docs. These instructions belong to the Models rule in the Claude Cookbooks CLAUDE.md.